Priya maintains a control-room tool for a community radio station. She has an empty child window and a participant object, and she wants the participant's picture to appear in that window.

The Canvas API of the Zoom Video SDK lets the SDK render video directly into a window. The Windows example in the Zoom plugin (anthropics/knowledge-work-plugins) does this in two steps. It fetches an `IZoomVideoSDKCanvas*` from `user->GetVideoCanvas()`, then calls `subscribeWithView` with the window handle, an aspect setting and a resolution setting.

```cpp
IZoomVideoSDKCanvas* canvas = user->GetVideoCanvas();
if (canvas) {
    ZoomVideoSDKErrors err = canvas->subscribeWithView(
        hwnd,
        ZoomVideoSDKVideoAspect_PanAndScan,
        ZoomVideoSDKResolution_Auto
    );
    if (err == ZoomVideoSDKErrors_Success) {
        // subscribed
    }
}
```

Since the call can fail, its `ZoomVideoSDKErrors` return value is compared with `ZoomVideoSDKErrors_Success` to learn whether the subscription worked.